**Preparing for the week with a few plain questions**

Graham, a finance manager, spends Sunday evening clicking through events one at a time to see what is coming and who will be in the room. With Claude's Google Calendar connector turned on in a conversation, he can ask in ordinary language instead:

* "What meetings do I have tomorrow?"
* "Do I have any conflicts next week?"
* "Who's attending the budget review meeting?"
* "Add a 30-minute budget review to my calendar on Friday at 2 PM"

Graham can keep going in the same conversation with follow-ups about attendees, event timing and duration, or related meetings and patterns. The last request changes his calendar rather than reading it, and in some settings, such as the **Auto** permission mode, Claude can make such a change without asking first.